# Troubleshooting: old Claude Code sessions vanished after the HIPAA configuration was applied

**Symptom.** A developer in a Claude Enterprise organization opens Claude Code or Claude Desktop and finds older sessions, tasks, or prompt history missing.

**Likely cause.** With the HIPAA configuration applied (unified or earlier), computers can permanently delete local work that has been idle for 30 days, or for the cleanup period that the administrator or developer set. The cleanup can start within minutes of the app next opening. It reaches Code tab sessions, Cowork (local mode) tasks, and Claude Code transcripts and prompt history. "(local mode)" refers to a local session rather than a cloud session: Claude Code in the terminal, Claude Code in the Code tab of Claude Desktop, or Cowork in Claude Desktop.

**What changed recently?**

- *The configuration was just applied.* Idle work became subject to deletion at that point.
- *The member just received Claude Code access.* With the configuration already applied, granting access exposes the member's idle work to the same deletion. A move from a **Chat** seat to a **Chat + Claude Code** seat counts as granting access.
- *The organization moved from the earlier (local mode) configuration to the unified one.* The move itself doesn't delete local work. The cleanup that was already running on the computer simply continues.

**Prevention.** The deletion is permanent, so backups have to come first. Developers should back up local work before the administrator deploys managed settings, and members should do the same before they're given access to Claude Code.